A lab operations manager who administers Claude for a Team organization keeps getting messages from researchers locked out of their desktop research app, and he finds nothing to switch on for them.

After access to the standalone Claude Science app ended on December 16, 2026 (January 8, 2027 for Enterprise), members can use Claude Science (beta) only once it is available for the organization and an admin turns it on. Until then, their app work stays where it is, but they can't use the app to access it.

He checks availability at **Organization settings > Claude Science**. If his organization is waiting for access, an email will arrive when he can turn it on. In the meantime, members may be able to add their app work to Claude if **Allow members to add previous Claude Science app work** is on.